**Why a one-segment wildcard can reach a nested file in Claude Code**

A file such as `src/deep/a.ts` can be covered by a Claude Code permission rule whose wildcard spans just one path segment. The wildcard matches the directory `src/deep/`, and under gitignore matching a matched directory brings the files beneath it along. That is what happens with `Edit(src/*)`. The single asterisk `*` stays inside one segment and may sit anywhere in a `Read` or `Edit` pattern, while the wildcard that crosses directories is the double asterisk, `**`.